`AnthropicVerification` is the AWS role through which Anthropic gets access when you link an AWS account in the Verification Portal, and its sole permission is reading its own definition. The other clouds grant different access. On Google Cloud, Anthropic receives read-only access to the project's basic details and its IAM policy. On Microsoft Azure, it receives the Reader role on the subscription, which can view resources, settings, and some data such as logs.